Exit code 1 with no interface is what Windows users of Claude Code v2.1.287 or later get after piping or redirecting input into `claude` without `-p`. The same happens if a launching program supplies stdin, since falling back to the console for keystrokes isn't possible on Windows yet. Starting `claude` directly, input untouched, in Command Prompt, PowerShell or Windows Terminal restores the interactive session. The text written to stderr begins `Claude Code can't read the keyboard here`.